`code_execution_20260120`, the code execution tool version that adds REPL state persistence, is available on Claude Fable 5, Claude Mythos 5, Claude Opus 4.5 and newer, and Claude Sonnet 4.5 and newer. Support for it was added to the Claude API client SDKs on June 18, 2026. The SDKs that include it are those for Python, TypeScript, Go, Java, Ruby, PHP, and C#.